**Provisioning in the road trip planner quickstart**

Anthropic's road trip planner quickstart, a Claude Managed Agents sample in the claude-quickstarts repository, is provisioned with two commands:

```bash
npm install
./agents/setup.sh
```

The setup script calls `ant apply` with the `--yes` flag. For this to work, the machine needs version 2.0 or later of the `ant` CLI, plus `jq`.

Four resources come out of the apply. The first is an environment whose networking reaches only `developer.nps.gov` and `api.windy.com`. The second is a vault, the store for the vendor credentials. The third is a reviewer agent, set to Opus with a review-only prompt. The fourth is the planner agent, which has bash turned on and `web_search` and `web_fetch` turned off, and which carries a `multiagent` coordinator roster that names the reviewer's file.

The IDs of these resources go into a lockfile, `claude-lock.json`. Each one is written the moment its resource exists, not at the end of the run. An apply that fails halfway therefore resumes from the point where it stopped. Once a run has finished completely, running setup again applies any edits made to the files for the vault, the environment and the two agents.

Provisioning can be checked in two ways. The lockfile should contain four resources, and the planner's roster should show the reviewer's ID and version when retrieved like this:

```bash
ant beta:agents retrieve --agent-id "$(jq -r '.resources["./agents/roadtrip-planner.md"].id' claude-lock.json)" --transform multiagent
```

The inner `jq` expression pulls the planner's ID from the lockfile for the retrieve call.